Amara, a maintainer in the Model Context Protocol (MCP) project, has just created a repository for an unproven protocol idea and is about to publish a package from it. She worries that people will install it believing it is finished work.

The ground rules for experimental MCP extensions speak to this. A repository with the `experimental-ext-` prefix needs to indicate its experimental status clearly, for example in the README. Published packages need names that indicate that status too, so a plain, finished-sounding package name does not meet the rule.

There is also an ownership requirement: every experimental extension needs to be associated with a Working Group or Interest Group. Before publishing, Amara should confirm which group the work belongs to, state the experimental status in the repository, and choose a package name that signals it.